# Troubleshooting mistaken assumptions about MCP conformance rules

Each entry covers a misreading of SEP-2484, the Model Context Protocol (MCP) Process SEP created on 2026-03-27 that requires conformance tests for in-scope Standards Track SEPs to reach `Final`.

**Symptom: a contributor cites SEP-1627 as the governing proposal for conformance testing.**
SEP-1627 was superseded. SEP-2484 replaced it by recognizing the conformance repository as the canonical home of the tests and by formalizing that repository's role in the SEP lifecycle.

**Symptom: someone prepares golden traces as language-neutral fixtures.**
That approach belonged to SEP-1627 and was not adopted. The accepted model is built from scenarios and checks, and it trades language neutrality for runtime expressiveness. Scenarios are written in TypeScript.

**Symptom: a team assumes that SEP-2484 delivered a protocol debugger.**
SEP-1627's protocol-debugger ideas were described as valuable future work, outside what SEP-2484 carried forward.

**Symptom: an author does not know how to start a scenario for a SEP.**
SEP-2484 named a scaffolding command that takes the SEP number. It was due in the conformance repository before SEP-2484 reached `Final`:

```bash
npx @modelcontextprotocol/conformance new-scenario --sep <number>
```

**Symptom: a sponsor treats SEP-2484's "Prerequisites for Final status" as a list for every new SEP.**
That list was SEP-2484's own reference implementation checklist and does not recur. It held four pieces of conformance-repository work: a published `MAINTAINERS.md` together with a listing of the repository in MCP governance documentation, a harness that accepts a draft spec-version tag as a negotiable protocol version, the scaffolding tool, and the structured `sep-NNNN.yaml` traceability format with its schema.